An export of Claude Compliance API activities lists files, project documents and artifacts without readable names, and adding them takes a second call per item. Two conditions must hold: the item has not been deleted, and the activity includes a `claude_artifact_version_*`, `claude_proj_doc_*` or `claude_file_*` ID. Send that ID to the corresponding metadata endpoint. The credential for this request is a Compliance Access Key carrying `read:compliance_user_data`.